**Inherited prompt text and an unproven speedup**

A developer tuning a Claude API agent for a faster first token may inherit a system prompt, skills and tool descriptions composed for earlier models. A review of that text cannot be assumed to save time, because a tool with too little description may come out with a longer one, adding input. The review is run with the `claude-api` skill's `prompt-audit` subcommand, and the resulting edits need their own timing before anyone counts them as a speedup.